A treasury analyst wants to reprice only the swaps and staking lockups from the quarter, leaving other activity alone. He also knows that some transactions in his ledger have never been classified.

In the TRES Finance plugin for Claude Code, `tres-asc845-swap-reprice-skill` can narrow its TRES query to chosen classification activities. It passes the selected activity tags like this:

```
tx_Classification_Activity_In: ["STAKING LOCKUP", "SWAP"]
```

None, one or many tags may be selected, and when none are given, all activities are included. The filter has a side effect that matters to this analyst: transactions with `classification: null` are excluded whenever it is used. His unclassified transactions would drop out of the run. For that reason the skill applies the filter only when the user explicitly requests it.